**Who's behind Cove, the visual AI workspace built on Claude?**

Veterans of Google Maps, Uber Eats and Stripe founded Cove with the aim of creating a new paradigm for human-AI interaction. Three co-founders are quoted in the Cove customer case study on claude.com. Stephen Chau is identified as a co-founder, Andy Szybalski as co-founder and design lead, and Mike Chu as co-founder and engineering lead. Szybalski speaks there about the complexity of Cove's prompt, Chu about model behavior and architecture, and Chau about how people use the product and where it is heading.